Mei is joining a team that builds a tutoring chatbot in Python. A colleague's branch groups the turns of each conversation with Claude using an SDK feature that she cannot find in her own environment, where the Anthropic Python SDK is pinned at 2.1.0.

The missing feature is message threads. The Anthropic Python SDK added support for message threads in version 2.2.0, released on 2026-10-23. Her installed 2.1.0 dates from 2026-10-21, two days earlier, and predates that support. To run her colleague's branch, Mei needs to raise the pin to at least 2.2.0, and the team's requirements should name 2.2.0 or later as the minimum for any code that relies on message threads.